**My Workflow tool sometimes gets its subtasks as a string instead of an array. Should I reject those calls?**

You can recover them. Anthropic's Python orchestration-mode example for the Claude API, where a Workflow tool fans subtasks out to parallel subagents, handles this in `normalize_subtasks`. It accepts a real array, an array JSON-encoded into one string, or newline-separated text:

```python
def normalize_subtasks(raw) -> list[str]:
    if isinstance(raw, str):
        try:
            raw = json.loads(raw)
        except json.JSONDecodeError:
            raw = raw.splitlines() if "\n" in raw else [raw]
    if not isinstance(raw, list):
        return []
    return [task.strip() for task in raw if isinstance(task, str) and task.strip()]
```

Strings go through `json.loads` first. If parsing fails, multi-line text is split into lines, and single-line text becomes a one-item list. Only non-empty strings survive, with surrounding whitespace stripped.